**`/clear` in Claude Code**

`/clear` is the Claude Code command to run when you move from one task to unrelated work:

```
/clear
```

There are two reasons to use it at that moment. Leftover conversation occupies room in the context window that the files for the next task need, and it costs tokens on every message you send afterward. Clearing between tasks is one of the actions you can take before automatic compaction runs.